While reviewing a pull request for a language-tutoring app, a senior engineer finds an unfamiliar dated string attached to the app's Claude API calls: `message-threads-2026-08-12`. The change was meant to shrink requests in long practice conversations, and she asks what the string does.

It is a beta header. On the Claude API, beta headers give access to experimental features and new model capabilities before they become part of the standard API. This one is required for message threads, a beta feature that keeps a conversation on the server for a short time so that each turn sends only new messages.

The string should stay in the pull request. Threads are in beta on every supported model, so the tutoring app sends the header together with the `thread` parameter on its `/v1/messages` requests, starting with `"thread": {"type": "create"}` on the first call.